A two-person team runs a bookkeeping connector for Claude, and customers use it daily. Mateo has written a tool that accepts receipt scans, and he wants to try it on the live server before customers notice it. By default, everyone who uses a connector can see a new tool once it's deployed.

The control is in the MCP server's `tools/list` response, which tells Claude what tools the server offers. To test the tool privately, Mateo includes it in `tools/list` responses only for his test accounts. He also sets `cacheScope` to `"private"` in all his `tools/list` responses, including those that leave the new tool out.

Claude can keep an account's `tools/list` response for up to about six hours, so he adds each test account before it connects. Receiving files relies on the experimental File Uploads and Downloads extension, which can have breaking changes.